# Review: locking bootstrap-managed Macs to Claude Desktop on 3P

An administrator submitted this plan for Macs that get their Claude Desktop configuration from a bootstrap server. Some of the Macs are still below version 4.16336.0. The goal is to keep staff on third-party inference (3P) and to let a pilot group switch modes.

| Location | Key | Value |
| - | - | - |
| Staff MDM profile | bootstrap keys | set |
| Staff MDM profile | `disableDeploymentModeChooser` | `true` |
| Bootstrap response | `deploymentMode` | `3p` |
| Pilot MDM profile | `deploymentMode` | `anny` |

**`deploymentMode` is in the wrong place.** Claude Desktop ignores this key in a bootstrap response. Move it to the staff profile. The bootstrap keys there count as a connection, which `3p` needs: with nothing to connect to in the same managed source, the app opens standard Claude Desktop. With both in place, the sign-in screen drops **Or sign in with Claude.ai**.

**The older key doesn't hold here.** On a device without a bootstrap server, `disableDeploymentModeChooser` set to `true` acts like `3p` unless `deploymentMode` is `1p`. These Macs have a bootstrap server, whose response replaces the profile's value.

**The older Macs need cover.** Versions before 4.16336.0 read `disableDeploymentModeChooser`, not `deploymentMode`. Until every Mac has updated, set it to `true` in the profile and in the bootstrap response. If the profile is re-exported from the in-app configuration window, check for the key and add it when it isn't `true`. The same pairing applies to a profile that gains `1p` and sets nothing to connect to.

**The pilot value has a typo.** Claude Desktop treats a misspelled value as `3p`, so `anny` would restrict the pilot group. Write `any`.